**Q: Two table problems with the `docx` npm package: shaded cells are solid black, and the layout breaks in Google Docs. What's going on?**

Anthropic's docx skill lists both among its docx-js gotchas. Black cells come from the `SOLID` shading type, which renders black, so use `ShadingType.CLEAR` instead.

The layout problem points to widths. A docx-js table needs its widths set twice: `columnWidths` on the table itself and `width` on every cell. Both should use `WidthType.DXA`, the absolute unit in which 1440 equals one inch, because PERCENTAGE widths break in Google Docs. Check the arithmetic as well, since the column widths must sum to the table width.